**Is there a Claude plugin that helps me stop committing API keys in my .env files? I use 1Password already.**

Yes. 1Password Developer Tools is a plugin listed in the Claude marketplace at claude.com/marketplace/plugins/1password. According to its listing, the plugin keeps secrets, API keys and tokens out of committed .env files. It does so by importing those files and mounting them as 1Password Developer Environments, which hold the secrets in place of a file checked into version control. The listing page has an "Add to Claude" link for adding the plugin.